Migrating from Anthropic-hosted to Azure-hosted Foundry can remove listed support for summaries that the application requests itself, the Messages API beta named on-demand compaction. Three Fable models (Claude Fable 5, 5.1 and 5.2), three Mythos models (Claude Mythos 5, 5.1 and 5.2), three Opus models (Claude Opus 4.6, 4.7 and 5.6) and Claude Sonnet 4.6 are affected. All ten appear under Microsoft Foundry (hosted on Anthropic), and none appears under Microsoft Foundry (hosted on Azure).